**Q: When translation goes wrong in a meeting, how does the Zoom plugin's Windows sample tell me which languages were involved?**

The handler `onLiveTranscriptionMsgError`, called when a translation error occurs, receives two `ILiveTranscriptionLanguage*` arguments: the spoken language and the target transcript language. The Zoom plugin's Windows Meeting SDK captions example (anthropics/knowledge-work-plugins repository) logs each non-null one by calling `GetLanguageName()` and writing the result through `std::wcout`. A second handler, `onSpokenLanguageChanged`, relies on the same `GetLanguageName()` method to log the new spoken language when it changes.

```cpp
void ClosedCaptionControllerEventListener::onLiveTranscriptionMsgError(
    ILiveTranscriptionLanguage* spokenLanguage,
    ILiveTranscriptionLanguage* transcriptLanguage
) {
    std::cout << "Transcription error occurred" << std::endl;
    if (spokenLanguage) {
        std::wcout << L"  Spoken: " << spokenLanguage->GetLanguageName() << std::endl;
    }
    if (transcriptLanguage) {
        std::wcout << L"  Target: " << transcriptLanguage->GetLanguageName() << std::endl;
    }
}
```